**Q: We've used Claude Code for a long while and our repos are full of CLAUDE.md instructions. Do I have to rewrite those for Claude Tag?**

You don't. When Claude Tag clones a repository that it has been granted, that repository's context files load, and they use the same format as in Claude Code. These are the files that load:

```text
CLAUDE.md
.claude/rules/*.md
```

Loading depends on the repository having been granted to Claude, and it happens when Claude clones it. One file does not carry over: the repository's `.mcp.json` is not loaded. An MCP server has to reach Claude Tag as a connector or through an attached plugin instead.